Not every network is equally reliable, and a Claude API integration that has to hold one connection open until a long answer arrives is exposed to any break in it. Polling for results takes away the need for that unbroken connection. Claude Platform offers this approach in the Message Batches API, which can help manage the risk of network problems when requests run for a long time.